A team planning to pair a Claude Mythos model with summary-plus-verbatim-tail conversations will find no Mythos entry on one AWS option. Its fourteen supported models are Claude Haiku 5.5, Sonnet 4.6, Sonnet 5, Sonnet 5.5, Sonnet 5.6, Opus 4.6, Opus 4.7, Opus 4.8, Opus 5, Opus 5.5, Opus 5.6, Fable 5, Fable 5.1 and Fable 5.2. That option is Claude Platform on AWS, where keep-tail compaction, which summarizes older turns and keeps recent ones word for word, is in beta on the Messages API.